To write content that reflects a person's specific angle and not only their facts, Pressmaster gives Claude an accumulating record of that person to reason across. Interviews, voice recordings and uploaded materials feed it, as does each interaction with the platform, so it grows over time. Anthropic's case study places this personalized knowledge model at the center of the Pressmaster experience, and the company calls it the Twin.